**Q: People keep saying bad chunking ruins RAG. What does that failure actually look like?**

The Claude Academy course "Claude with Amazon Bedrock" gives a concrete case. In RAG (Retrieval Augmented Generation), a document is cut into pieces called chunks, and a retrieved chunk goes into the prompt along with the user's question. Suppose a report has a medical research section and a software engineering section, and a user asks, "How many bugs did engineers fix this year?" If the document was chunked poorly, the pipeline can retrieve the medical research chunk, simply because that section happens to use the word "bug" in a different context. The prompt now carries medical text for a software question, so the user may get information about medical research instead of software engineering.